**Claude Code Base Action: secrets for all sensitive values**

The Claude Code Base Action (`anthropics/claude-code-base-action`) is a GitHub Action for running Claude Code in workflows. Its README extends the rule of using GitHub secrets, rather than values committed to the repository, beyond the Anthropic API key. The rule covers all sensitive values, including API keys, access tokens and credentials. The README also recommends always using short-lived tokens when possible.